**My eval feeds PDFs to Claude and gets charts back. Is listing filenames in the results enough?**

No. In the Claude API eval hill-climbing workflow (run the eval, read failures, change something, rerun), a person reviewing a case should be able to see the artifact itself. That applies whenever the flow consumes or produces visual or structured material: input images or PDFs, computer-use screenshots, generated HTML, SVG or plots, and files the model wrote. The full report viewer renders these in its Transcripts tab. It ships with prebuilt slots for them, so your eval runner only has to fill those slots. Without the full viewer, the reviewer opens each file from its referenced path.